`inputs`, `outputs`, `output_behavior` and `usage` are fields of the `BetaDream` object that the Claude API's Cancel a Dream endpoint returns for a dream, an asynchronous memory-store job in the research-preview Dreams API. In the example response, the two arrays hold memory store entries, `output_behavior` has type `create_new`, and `usage` reports four token counts.

```json
{
  "inputs": [{"memory_store_id": "x", "type": "memory_store"}],
  "output_behavior": {"type": "create_new"},
  "outputs": [{"memory_store_id": "memory_store_id", "type": "memory_store"}],
  "usage": {
    "cache_creation_input_tokens": 0,
    "cache_read_input_tokens": 0,
    "input_tokens": 0,
    "output_tokens": 0
  }
}
```